**`SessionKeepAliveSeconds` and `SessionId`**

`SessionKeepAliveSeconds` is an `ExecuteStatement` field in the Amazon Redshift Data API that opens a reusable session. It accepts values from 0 to 86400. The response includes a `SessionId`, and passing that ID on later calls runs them in the same session, so they reuse temp tables, `SET` state and the like. Both fields appear in the example request of the redshift-api skill in Anthropic's claude-tag-plugins repository:

```json
"SessionId": "optional-existing-session",
"SessionKeepAliveSeconds": 300
```